At a property-management startup, an engineer tuned the tenant-request agent by switching the model, rewriting the prompt and changing a setting all in one afternoon. The cost dropped, and nobody can say which edit caused it or whether it was luck.

The Claude API skill's `hillclimb` command, an automated search over effort, model and prompt edits, imposes the discipline he skipped. Every round tests exactly one proposed change against the complete evaluation set. A change survives only if two things are true: the measured number moved, and the usage data shows the mechanism the search predicted. When Anthropic's tau2-bench retail search lowered effort on Claude Opus 5, for instance, the evidence was output tokens down 34% with the call count flat. After three consecutive rounds without a gain, the search stops and re-tests its winning configuration on fresh runs.